Hanne's aquarium has a filter hose that keeps slipping off the rim. She has a pencil drawing of a clip on an envelope and is about to ask Claude for "a clip" and nothing more.

With Claude 3D Builds, the beta artifact type for designing objects on Pro, Max, and Ultra plans, her request should cover three things: what the object is for, any sizes it must fit, and how she plans to make it. She writes that the clip holds a hose, gives the hose and glass measurements, and says she will print it. A photo or sketch can be attached, so the envelope drawing goes in too. Claude may reply with a few questions, such as which printer or tools she owns. She should expect a first design to take several minutes, and longer for something complex.